**Testing whether an MCP server starts on its own**

Running a Model Context Protocol (MCP) server's command by hand shows whether the server is able to start at all, with no client involved. Together with a second look at the path to the server script, this is the way to investigate two messages from the Ruby client of the "Build an MCP client" tutorial: `Failed to write to server process` and `Server process has exited`.